A newly created OIDC federation rule can reference one workspace and still cover the organization's every workspace. This happens when the rule applies to all workspaces and also has a workspace set, because the organization-wide setting wins. In the Claude API's `GET /v1/compliance/activities` feed, the `platform_federation_rule_created` activity reports that setting in `applies_to_all_workspaces`, while the referenced workspace's tagged ID, when there is one, is the optional `workspace_id`.